Frameworks rarely stick for Lena, a children's book author, until she watches someone apply them from start to finish. She also doubts that one blanket policy on AI could suit both her picture books and her school-visit handouts.

"AI Fluency for creative work", on Claude Academy, includes the worked example she needs. Its "Putting it all together" part follows one illustrator's work and workflows through the full analytical flow. The illustrator's practice is articulated first. The work is then analyzed with the course's two tools, the Creative Value Lens and the Production Lens. Finally the competencies of Delegation and Diligence are applied, and different pieces of work land at different outcomes. Lena can trace the same sequence for her books and her handouts separately, ending in documented decisions.